Disabling an unused OpenTelemetry destination frees no room for another in a Claude organization, since the cap of 10 includes disabled destinations. Two more numbers apply to each destination, the endpoint where the Claude API sends spans. The first, 2,048 characters, is the maximum length of an endpoint URL. The second, 1,000, is the most workspaces that can be selected for one destination.